**Q: I want the CA key kept out of our Claude Enterprise MCP tunnel deployment. Generating the CA ourselves should take care of that, right?**

Generating the certificate authority (CA) yourself is not enough. If you choose the "your own CA" option, the CA key is still in the deployment, just as it is with a setup token. In both of those options the tunnel stack's setup component issues and renews the server certificate for the proxy.

To keep the key out, choose the "your own server certificate" option. The CA key then stays in your own certificate system. In exchange, you take on the server certificate: you issue it, check it and renew it. An Owner or Primary Owner adds your CA in claude.ai.